**A `Stop` agent hook that verifies tests**

A `Stop` agent hook in Claude Code spawns a subagent to check a condition before Claude is allowed to finish. This one, using the experimental `"agent"` type, verifies that all unit tests pass and has a 120-second timeout:

```json
{
  "hooks": {
    "Stop": [
      {
        "hooks": [
          {
            "type": "agent",
            "prompt": "Verify that all unit tests pass. Run `npm test` and check the results. $ARGUMENTS",
            "timeout": 120
          }
        ]
      }
    ]
  }
}
```

The hook can run the tests only if an allow rule such as `Bash(npm test *)` is in place.